Platform availability for keep-tail compaction, Claude's method of summarizing older turns while retaining recent ones word for word, is beta on all six platforms that offer it: the Claude API, Amazon Bedrock, Amazon Bedrock (bedrock-runtime), Claude Platform on AWS, Claude Models on Google Cloud (Google managed) and Microsoft Foundry. One of them has a special requirement. On Amazon Bedrock's `bedrock-runtime`, the feature is reached through the InvokeModel API, and the beta, `compact-2026-09-04`, is sent in the request body.